**Decision Guide: Financial-Analysis and Private-Equity Templates**

Six Claude Managed Agent templates in Anthropic's anthropics/financial-services repository belong to the financial-analysis and private-equity verticals. Each is directed by a steering event (a text pattern) and has three leaf workers, or subagents, of which one has the `Write` tool.

**You need a model as a file.** Choose `model-builder` (financial-analysis) for DCF, LBO, 3-statement or comps models. Send `Build <dcf|lbo|3-stmt> for <ticker>, assumptions: {...}`. Workers are data-puller, builder (`Write`) and auditor.

**The general ledger and subledger need reconciling.** `gl-reconciler` (financial-analysis) finds breaks, traces the root cause and routes them for sign-off. Send `Reconcile GL vs subledger, trade date <D>, classes: <list>`. Workers are reader, critic and resolver (`Write`).

**An onboarding packet has arrived.** `kyc-screener` (financial-analysis) parses the documents, runs rules and flags gaps. Send `Screen onboarding packet <id>`. Workers are doc-reader, rules-engine and escalator (`Write`).

**A period is closing.** `month-end-closer` (financial-analysis) covers accruals, roll-forwards and variance commentary. Send `Close <entity> for period <YYYY-MM>`. Workers are ledger-reader, rollforward and poster (`Write`).

**Portfolio company valuations need review.** `valuation-reviewer` (private-equity) ingests GP (general partner) packages, runs valuation and stages LP (limited partner) reporting. Send `Review portco valuations for fund <X> as of <date>`. Workers are package-reader, valuation-runner and publisher (`Write`).

**LP statements are awaiting distribution.** `statement-auditor` (private-equity) audits them first. Send `Tie out statement batch <id> against <fund> NAV pack`. Workers are statement-reader, reconciler and flagger (`Write`).

Anthropic states that these agents do not post to a ledger or approve onboarding, and that every output is staged for human sign-off.